While debugging a Claude Managed Agents session (beta), a developer may simply want a printout of its events, one line each with type and ID. The event history can span multiple pages, yet the Ruby block only ever receives single events, because the SDK moves from page to page on its own. The pair of calls responsible is `client.beta.sessions.events.list(session.id)` followed by `auto_paging_each`.

```ruby
events = client.beta.sessions.events.list(session.id)

events.auto_paging_each do |event|
  puts "#{event.type}: #{event.id}"
end
```